The default logger of the Anthropic TypeScript SDK, `globalThis.console`, prints HTTP headers and bodies along with the text of a log message. On Node.js and Bun, nested values in that output are shortened: a request's `messages` field, for example, appears as `[Array]`. Custom loggers can behave differently. Some of them, pino being one, print only the message text, so headers and bodies don't appear. What is visible therefore depends on the logger in use.